**Triage table in prose: which object does this request touch? (Managed Agents, Rust)**

Three requests about outside access arrive for a Managed Agents (beta) setup written with Anthropic's Rust SDK. Each one maps to a different piece of configuration.

**"The agent must reach our build host."** This is a networking matter, so it belongs to the environment. Network access is set on the cloud config through `BetaCloudConfigParams::new().networking(...)`:

```rust
let network = BetaLimitedNetworkParams::new(); // needed hosts go in .allowed_hosts([...])
let params = EnvironmentCreateParams::new("my-dev-env")
    .config(BetaCloudConfigParams::new().networking(network));
let environment_id = client.beta().environments().create(params).await?.id;
```

The build host is added to the `.allowed_hosts([...])` list on `network`.

**"This job has no use for the web."** Web fetch and web search are tools, and their switches are in the agent's toolset, `BetaManagedAgentsAgentToolset20260401Params`. An agent with no need for the web should have both disabled, which takes two `.add_config(...)` calls: one with `BetaManagedAgentsWebFetchToolConfigParams::new().enabled(false)` and one with `BetaManagedAgentsWebSearchToolConfigParams::new().enabled(false)`. A request to turn either on is justified only when the job needs the web.

**"Nobody should have to handle approvals, so use `auto`."** The permission policy is also on the toolset, set in its default config with `.permission_policy(BetaManagedAgentsPermissionPolicy::auto())`. The request rests on a misreading, though. A tool call under `auto` can pause and wait for the developer's approval, and the loop that streams the session's events has to respond. That loop can ask a person or apply the application's own rule. For a run that nobody is watching, the right answer is to deny.